`req.zoomToken` and `req.zoomScopes` are the two request properties set by `requireScopes`, the example Express.js middleware in the Authorization Patterns reference of the Zoom plugin for Claude. They are set only when the token has every required scope. `req.zoomToken` holds the token info and `req.zoomScopes` holds the token's list of scopes, both for downstream use. The middleware then calls `next()`.

```javascript
// Attach token info to request for downstream use
req.zoomToken = tokenInfo;
req.zoomScopes = tokenScopes;
next();
```